**Timeline of the math calls in `k12-lesson-plan-creation`**

Before drafting a math lesson, Anthropic's `k12-lesson-plan-creation` skill (repository anthropics/k12-teacher-skills) queries the Learning Commons Knowledge Graph when it is connected. Only two values pass between calls: the standard's `caseIdentifierUUID` and the `lessonIdentifier` that `find_curriculum_lessons` returns. Those two dependencies set the order.

**First: the standard.** It is resolved through `find_standard_statement` with `academicSubject="Mathematics"`. Three things are extracted: the verbatim statement text, the `code`, and the `caseIdentifierUUID`, which is stored because all later calls require it. If the statement has lettered sub-parts, the quotation covers the sub-part or sub-parts that the lesson targets, and the parent is named by code.

**Second: one parallel batch.**

```
find_standards_progression_from_standard(caseIdentifierUUID, direction="backward")
find_learning_components_from_standard(caseIdentifierUUID)
find_misconceptions_for_standard(caseIdentifierUUID, subject="Mathematics")
find_curriculum_lessons(caseIdentifierUUID=<uuid from step 1>, author="Illustrative Mathematics")
```

The backward progression supplies the single primary prerequisite standard, which goes verbatim into the LEARNING GOAL section. Leaving the prior standard unnamed is, in the skill's terms, a critical failure. From the curriculum results, one lesson is selected as most relevant, with grade-level match considered first.

**Third: the materials.**

```
find_materials_for_lesson(lessonIdentifier, materialSource=["lesson", "activity"])
```

The skill keeps activity names and their sequence, the problem types and unknown positions addressed, and any explicit discourse moves. Full activity narratives and student-facing text are discarded and must not be reproduced verbatim.

**Without a call:** two or three SMPs (standards for mathematical practice) are chosen from training knowledge.